**We sync our directory from Okta. What do those changes look like in the Compliance API Activity Feed?**

They arrive with `actor.type` set to `scim_directory_sync_actor`. That type means an identity provider pushed the change through SCIM directory sync, and it applies to providers such as Okta, Microsoft Entra ID and JumpCloud.

The actor has three key fields: `workos_event_id`, `directory_id` and `idp_connection_type`. The last one describes the identity provider connection, with values such as `OktaSCIMV2` or `AzureSCIMV2`. It is nullable, so any code that groups directory sync changes by connection type has to cope with a null value there.